An online shop's support agent, built on Claude Managed Agents, issues refunds through a custom tool that the shop's server executes with its own payment key. In code review, a teammate points out that the handler issues a refund for every tool request it sees, checking only the event type and the tool name.

The handler is missing a condition. An `agent.custom_tool_use` event carries an `evaluated_permission` field. The orchestrator, meaning the process that reads the session's SSE stream, should execute the call directly only when the value is `'allow'`. The values `'ask'` and `'deny'` need different handling and must not fall into the same branch.

In TypeScript, with `issue_refund` as the shop's own tool name:

```ts
if (event.type === 'agent.custom_tool_use' && event.name === 'issue_refund' && event.evaluated_permission === 'allow') {
  // execute with the host's key, then send user.custom_tool_result
}
```